**True or false: customer-owned storage on Google Cloud**

These statements concern Enterprise Frontier Safeguards (EFS), in beta, and its customer-owned storage, which stores a workspace's Sealed Safety Data in a Google Cloud Storage bucket that you own.

**"A typo in the bucket name can be edited later in the Claude Console."**
False. Once you click **Continue** in the **Connect storage** dialog, the project number, bucket name and Google Cloud region are set. Changing any of them means deleting the storage destination (Anthropic's record of the bucket) and connecting it again. The name must be new and unlikely to be taken, and the region stays `us-east5` unless you select another.

**"Sealed Safety Data is permanently gone the moment it turns 28 days old."**
False. The bucket's lifecycle rules delete an object after it is 28 days old, and permanent removal comes at least a day later.

**"On Claude Models on Google Cloud (Anthropic managed), the dialog asks which provider to use."**
False. It skips that question and prefills the number of the project whose organization will use the bucket. Any other behavior signals the wrong organization, and the fix is to open the Claude Console from that project.

**"In the Python or TypeScript SDK, the reason for a refused Admin API storage request is in the error's text."**
True. The text holds the entire response body, so look in it for `error.details.error_code`.

**"The Rust SDK works the same way."**
False. A Rust error's text does not contain the body. Call `error_code()` on the API error to get the code.